**Permission mode: Auto and Accept edits**

The permission mode in the Claude desktop app's Code tab determines whether Claude Code waits for your approval, and it is shown in the row under the prompt box. In **Auto** or **Accept edits** mode, Claude applies its file changes itself. An indicator such as `+12 -1` then appears so that you can review those changes in the diff view. **Manual** mode differs: there Claude waits for approval before applying each change.